Which AWS permissions does a restaurant-inventory agent need? Its developer is writing the role for a self-hosted Claude Managed Agents server on the `bedrock` provider and has seen two different lists. The answer depends on `inference.api` (`CMA_INFERENCE__API`), a `bedrock`-only setting that picks the Amazon Bedrock API carrying the calls.

The default is `invoke_model`, which goes with `bedrock:InvokeModel` and `bedrock:InvokeModelWithResponseStream`. The other value, `messages`, uses the Claude in Amazon Bedrock (`bedrock-mantle`) endpoint:

```yaml
inference:
  provider: bedrock
  api: messages
```

With `messages`, the server's AWS role needs `bedrock-mantle:CreateInference` in place of those two permissions, so the role should change along with the setting. Choosing `messages` also changes the default of `inference.model_id_prefix`, the text placed before each model ID, from `us.anthropic.` to `anthropic.`.